**Worked Example: Retuning Legal Builder Hub After a Change of Role**

Suppose a lawyer uses Legal Builder Hub, the community-skill discovery and installation plugin in Anthropic's claude-for-legal repository, and moves from contract work into legal project management. The plugin bases its recommendations on a practice profile, and hers still describes the old job. That profile is stored here:

```
~/.claude/plugins/config/claude-for-legal/legal-builder-hub/CLAUDE.md
```

She has two ways to bring it up to date now that her work has shifted. She can open the file and edit it directly, or she can repeat the interview that asks about practice type, industry, team size and tooling comfort:

```
/legal-builder-hub:cold-start-interview --redo
```

She re-runs the interview and gives her new practice type. Next she searches the watched registries, the GitHub sources of community skills that the hub follows, with `/legal-builder-hub:registry-browser`. The hub re-reads the profile on every run of that command, so the search draws on her updated answers. One of the default watched registries matches her new subject: lpm-skills, which covers legal project management, comes from Scott Margetts / LegalOps Consulting, and lives at `github.com/legalopsconsulting/lpm-skills`.

Later she is busy with a task in another plugin. The related-skills-surfacer runs inside other plugins, and during a task it checks whether the community has a relevant skill. The profile is also re-read each time `/legal-builder-hub:related-skills-surfacer` runs. According to the README, adjusting the practice type, the industry or the watched registries sharpens future recommendations.